**Attaching a customer-managed key**

A customer-managed key encrypts the data of an Enterprise Frontier Safeguards workspace (beta, Claude Platform) with a key of your own. You attach it by selecting it under **Encryption key** in the Claude Console and saving. The attachment is permanent, and it turns off some features, so review the limitations of customer-managed keys beforehand. If the workspace already serves traffic, allow up to a day after saving for the key to take effect.